Reloading the page while an Allow/Deny prompt is open does not lose the prompt in the assistant-ui × Claude Managed Agents quickstart. The reason is that the approval gate is a stopped session rather than UI state: the request sits in the session's event log, and the reducer derives `approval: { id }` on the tool part from it. The session stops and waits whenever a tool like bash requires sign-off, announcing this with `stop_reason: { type: "requires_action", event_ids: [...] }` on the event named `session.status_idle`.